After a setup script crashed halfway, an operations analyst at a retail chain considers simply running it again. The script creates one group per store region in the company's Claude Enterprise tenant, and he assumes that repeated names will be refused, leaving only the missing groups to be added.

That assumption does not hold for the RBAC Groups API, the part of the Claude API available to Claude Enterprise organizations only. The `name` of an RBAC Group is not uniqueness-enforced. A call to `POST /v1/organizations/rbac_groups` with a name already in use is not rejected for being a duplicate, so a full rerun can leave two groups called "Northeast". His script has to do its own bookkeeping, for example by storing the `id` from each returned `RBACGroup` object and skipping regions that already have one.